A QA tester opens the preview of an agent-built app and keeps seeing an earlier version of the pages. In Anthropic's archived riv2025-long-horizon-coding-agent-demo, previews are deployed to CloudFront, and when CloudFront returns old content the fix is to invalidate its cache. There are two ways to do that.

One is `make reset`, which includes CloudFront cache invalidation. It also wipes the rest of the agent's state, deleting the `agent-runtime` branch and emptying the S3 screenshots and previews buckets.

The other is a manual invalidation, with the distribution's ID in place of `DIST_ID`:

```bash
aws cloudfront create-invalidation --distribution-id DIST_ID --paths "/*"
```

Since the tester wants to keep examining the current build, the manual command suits him better, because it does not delete the branch or empty the buckets.